A delivery lead is drafting a project plan and has filled most of it with coding weeks. A colleague suggests that faster coding tools shift where the time goes. Accenture's work for Cox Communications supports that. The June 29, 2026 Claude case study says Claude Code changed how fast the team built Cox's marketing and sales agents. Katherine Mohrig, who leads the Cox engagement at Accenture, described the resulting split: "Only about 25% of our time is spent on actual development." She added, "The majority of our effort is data enrichment, validation and cleansing, security gateways, and partnering with the business for testing and buy-in." The figure describes that one team, and her list names the activities the lead's plan may be underweighting.